Anthropic's approval for Enterprise Frontier Safeguards (EFS) follows the platform's marking of a customer's user profile as eligible. The decision usually arrives within seconds. A mark is no guarantee, because Anthropic can still decline a marked customer. In the Claude Console the profile shows **Pending** or **Rejected** when those states apply, while an approval produces no display at all.